**Q: Video SDK app on Zoom. How do I get RTMS start/stop webhooks?**

Open your Video SDK app settings in Zoom Marketplace and add an Event Subscription for two events:

- `session.rtms_started`, sent when the RTMS stream is ready for a Video SDK session
- `session.rtms_stopped`, sent when that session's RTMS stream ends

This is the setup described in the RTMS webhooks reference of the partner-built Zoom plugin for Claude, kept in the anthropics/knowledge-work-plugins repository. Note the `session.` prefix: the `meeting.` and `webinar.` RTMS events are the ones selected on a General App, while the session events are added on a Video SDK App.